Some businesses lack a system that a commerce agent could use: a referral surface has no cart, and a venue has no restocks. Such a system is recorded as absent, beside three other states: live, sandbox, and the default, not wired yet. A data export instead yields a fixture-backed backend. The states apply per backend method, covering catalog and search, cart, orders, profile, policy content, and fulfillment for shopping, and metrics, listings, inventory and order issues, pricing, and campaigns for merchants. This mapping is question 5 of `/scaffold-commerce-agent` in anthropics/commerce-agents.